**I'm halfway through a long Claude Code conversation. If I turn on fullscreen now, do I lose it? And will I have to turn it on again tomorrow?**

No to both. Type this at the Claude Code prompt:

```
/tui fullscreen
```

The command switches to fullscreen rendering, the mode where scrolling is handled inside Claude Code, and saves your preference. Your conversation relaunches intact, so the work so far is still there. Later sessions open in fullscreen without further action, unless a fullscreen start fails. In screen reader mode the command prints an explanation instead of switching, except in attached background sessions.